A data science notebook product calls Claude through the SDK from a dozen places in its codebase. The developer has started pasting the same "if declined, try a different model" block after every call and wants to configure it once.

Client-side fallback is the match. It's the approach for developers who use the Claude SDK and want one setting on the client that retries refusals on another model. A refusal is a Claude API response with `stop_reason` set to `refusal`, returned when a safety classifier, a check on requests and responses, declines the request.

The developer should weigh two costs before removing the pasted blocks. Client-side fallback is in beta, and each retry is another request. If the notebook product needs the retry to happen within a single request, server-side fallback does that; it is also in beta and accepts only permitted models.